**`--workdir` must exist before `ant beta:worker poll` starts**

`ant beta:worker poll --workdir` names the working directory of a local, experimental worker for a self-hosted Claude Managed Agents server, and the worker doesn't create that directory. Make it first. In a new shell without `ANTHROPIC_API_KEY`, run the three `export` lines from `cma-server-admin bootstrap`, then use these commands in place of the start command that bootstrap prints:

```bash
mkdir -p "$HOME/cma-workspace" "$HOME/.config/cma"
cat > "$HOME/.config/cma/worker.inputrc" <<'EOF'
$include /etc/inputrc
set disable-completion on
EOF
histchars= HISTFILE=/dev/null INPUTRC="$HOME/.config/cma/worker.inputrc" \
  ant beta:worker poll --workdir "$HOME/cma-workspace"
```

Reserve this worker for the experiment and nothing else.